"Intake health" is a part of the weekly handoff message in the `handoff` skill of Anthropic's On-Call Kit. It reports the week's median and worst time from symptom onset to incident declared. Onset is taken from the alert/thread timeline, and declaration from the incident record. The skill says that if incidents routinely run 40 minutes before anyone declares one, that is the process finding of the week, adding: "you can't fix an intake path you don't measure."